Customer-owned storage is a partly reversible step in Enterprise Frontier Safeguards (EFS) setup on Claude Platform. While using this beta, a customer may switch to a different bucket or stop using its bucket, though stopping removes the workspace from EFS. The step can also permanently turn on Access Transparency, the feature that records Anthropic personnel access to the data it covers. The customer should plan for each bucket to serve a single Anthropic organization.